Trying a different model behind a trivia-night question writer looked like a one-word edit. Afterwards the developer found that two other settings had shifted: the US processing choice had vanished, and the effort level was no longer the one he had picked.

An agent update in Claude Managed Agents (beta) doesn't merge the `model` object with the stored one. What he supplies replaces the object as a whole, and fields he omits aren't kept. Leaving out `inference_geo` therefore removes the agent's geo pin.

The lone exception is `effort`. An omitted `effort` keeps its stored level if the model `id` stays the same, but resets to the new model's default if the `id` changes, as it did here. Restating both settings keeps them:

```python
client.beta.agents.update(
    agent.id,
    model={"id": "claude-opus-5-6", "effort": "high", "inference_geo": "us"},
)
```